Two support tickets reach the maintainer of a C# parking-garage assistant. Both show a 400 with the same error code when an agent session is started, so she nearly merges them as duplicates.

The code is `async_tools_unsupported`, which Claude Managed Agents (beta, header `managed-agents-2026-04-01`) returns at session creation for two different problems with async tools. The message text separates them:

- `does not support async tools` blames the model that the message names. Choose a model that supports async tools.
- `is not available for this session` means that Anthropic doesn't offer async tools to the caller or for the session's configuration, or has stopped offering them. Contact support.

If the assistant can work without async tools, one change fixes both tickets: omit the field. It is `AsyncTools` in C# and Go, `asyncTools` in Java and PHP, and `async_tools` in the API.